**The tools of nf-core/sarek, grouped by purpose**

A run of the nf-core/sarek variant-calling pipeline is shaped by its `--tools` parameter, which takes a comma-separated list of tool names and has no default. The companion parameter `--genome`, which takes values such as `GRCh38` or `GRCh37`, has no default either. The reference file for sarek 3.7.1 in Anthropic's Bio-Research plugin sorts the available tools into four groups.

Germline callers form the first group, with four entries. `haplotypecaller` selects GATK HaplotypeCaller, `freebayes` selects FreeBayes, `deepvariant` selects DeepVariant, and `strelka` selects Strelka2 germline. A GPU is optional for DeepVariant, and using one requires the NVIDIA Docker runtime to be configured.

Somatic callers make up the second group. `mutect2` is GATK Mutect2, `strelka` here means Strelka2 somatic, and `manta` handles structural variants. The name `strelka` is therefore listed as both a germline and a somatic caller.

Under the heading of CNV (copy number variant) callers, the reference places `ascat` for copy number, `controlfreec` for CNV detection and `tiddit` for SV (structural variant) calling. Structural variants are thus covered in two groups: by `manta` among the somatic callers and by `tiddit` among the CNV callers.

Annotation is the last group. It holds `snpeff` for functional annotation and `vep`, the Variant Effect Predictor.

Names from different groups can share one list. The value below combines two somatic callers with an annotation tool:

```bash
--tools mutect2,strelka,snpeff
```